**Why a join between settings and activity comes up empty**

Matching a Claude Compliance API settings response to Activity Feed records by a same-named field compares two different formats. The Effective organization settings response gives a bare UUID, whereas Activity Feed, chat, and project records give an `org_`-prefixed value like most other Anthropic APIs. Both fields are called `organization_id`. Compare the settings value with the records' `organization_uuid`, which is also the recommended replacement on chat and project records, where `organization_id` is deprecated.